**Is there anything about Deepgram in the Claude Cookbooks, and where would I look?**

Yes. The Claude Cookbooks, kept on GitHub as `anthropics/claude-cookbooks`, include a third-party section for Deepgram. It sits in the `third_party/Deepgram` directory, and its README carries the title "Deepgram <> Claude Cookbooks". The repository as a whole provides code and guides that help developers build with Claude, and this folder is the part given over to Deepgram, a company that offers speech-to-text, text-to-speech, text-to-text and language intelligence capabilities. Start with `third_party/Deepgram/README.md`, which introduces the company, points to a notebook for transcribing pre-recorded audio and lists resources for getting started with Deepgram.